Piped output was left untouched when Claude Code 2.1.326 unified how certain commands report their results, so anything reading that output through a pipe still sees the old form. What changed is the terminal view, where success, failure and warnings are now marked in one common way. The commands covered are `claude plugin`, `mcp`, `update`, `doctor` and `auth logout`.